Questions about an index's performance, its exposures, its constituents or its methodology call for index data, and Anthropic announced a way to bring MSCI's proprietary index data into Claude. The route is an MCP connector, a direct link from Claude to an institutional data platform. Introduced in Anthropic's "Cowork and plugins for finance" post, it is the MSCI connector.